**How to choose an effort level for Claude Opus 5**

The effort parameter on the Claude API governs how much the model thinks. These steps set it for Claude Opus 5.

1. **Begin at `high`.** This is the default for Claude Opus 5. Treat it as the baseline and let your evals (your own test sets for measuring quality) decide any move away from it.

2. **Retest inherited settings.** An effort default brought over from an earlier model needs a fresh effort sweep on your own evals, meaning a run of the same evals at different levels.

3. **Move down wherever quality holds.** On Claude Opus 5, `low` and `medium` deliver strong quality for a fraction of the tokens and latency of higher settings. Use them freely as your main way of managing token cost and response time.

4. **Move up for the hardest work.** Demanding coding and agentic tasks are the case for `xhigh`.

5. **Split code review into two passes.** Claude Opus 5 reviews with high precision and recall, catching real bugs at a high rate per pass, and the extra findings it raises are mostly genuine issues. Because that accuracy survives at lower effort, a quick pass can run at review time and a deeper one can follow later.

6. **Handle answer length separately.** User-facing replies from Claude Opus 5 are longer by default than those of earlier Opus models. Reducing effort can shrink the thinking, but it doesn't dependably shorten the visible reply, so ask for the length you want in the prompt.